To avoid executing the same tool calls twice, Claude Code does not re-send a request that fails once real output is underway. The rule applies when a stall, lost connection or server error hits an unfinished response in which Claude has completed a text block or tool call, or begun one after thinking. Completed content is kept, finished tool calls run, and the turn proceeds from their results. Versions before v2.1.199 threw away the partial output on a mid-stream server error and treated the entire turn as failed. The related notice is "The response above may be incomplete".